A computer science student is writing a thesis on software that sits between an agent and its tools to check or rewrite what passes through. He has read discussion of the idea in the Model Context Protocol (MCP) community and now wants to find where the experimental work lives.

MCP calls these components interceptors: validators that return pass/fail decisions and mutators that transform context payloads. The MCP Interceptors Working Group's experimental extension repository is `modelcontextprotocol/experimental-ext-interceptors` on GitHub:

```
https://github.com/modelcontextprotocol/experimental-ext-interceptors
```

For the reasoning behind the work, he can pair it with SEP-1763, the proposal that motivates the group. His thesis should describe the repository as experimental. The group's charter of 2026-04-21 listed SEP-1763 as Draft, so interceptors were not an accepted MCP primitive on that date.